**Someone on my team built a plugin under her own name in our `manual` marketplace. It needs new files. Who ships them, and how?**

She does, in claude.ai. A member-owned plugin in a `manual` marketplace gets new versions only from its owner, and the Plugins API cannot upload to it.

The API route is open for an organization-owned plugin in a `manual` marketplace, where you upload a version with Create a version. Check the pin before you do that. If the plugin is not pinned to a chosen served version, members can lose it after the upload because of content scanning. On a pinned plugin, members keep the served version in the meantime.